# Failed storage checks in the Google-managed data controls

Claude on Google Cloud's Agent Platform supports customer-owned storage, in which an end customer's Cloud Storage bucket is set for each region. The Claude API reports the verification of those buckets in a user profile's Google-managed data controls object, a beta feature that requires the `anthropic-beta` value `google-managed-data-controls-2026-09-01`. A check that did not pass appears as a `BetaGoogleManagedStorageFailedCheck` in a region's `failed_checks` array.

Such an entry answers three questions. Which check failed is given by `check`, with values such as `versioning`, `lifecycle_rules` or `kms_key_refused`. What went wrong is given by `message`, which also says what to change where the end customer can fix it. Whose access was involved is given by `role`.

The `role` field exists because some checks concern one of the accounts that Anthropic uses to reach the bucket. For those checks, it names the account's kind of access, one of `ingest`, `read`, `maintenance`, `media_erasure` and `verify`. A check that concerns none of those accounts has a `role` of `null`. Anthropic may add values, so client code should tolerate a role that it does not recognize.

The array's meaning depends on the region's status. Under `type: "failed"`, the region gave up retrying verification before the configured bucket passed, and the entries come from the last reported verification attempt. Under `type: "active"`, the entries come from the latest reported daily verification, and an empty array means that it passed. A non-empty `failed_checks` array therefore does not imply a `failed` status, since an `active` region can carry failed checks too.